The refresh token request in Zoom User OAuth 2.0 renews an app's access token. As shown in the Zoom plugin's Authentication Guide, it is a POST to `https://zoom.us/oauth/token` with Basic auth, formed by base64-encoding the client ID and client secret joined by a colon. The content type is form-urlencoded, and the body names the `refresh_token` grant and supplies the refresh token.

```bash
curl -X POST "https://zoom.us/oauth/token" \
  -H "Authorization: Basic $(echo -n '{clientId}:{clientSecret}' | base64)" \
  -H "Content-Type: application/x-www-form-urlencoded" \
  -d "grant_type=refresh_token&refresh_token={refreshToken}"
```